Correlation calls for a scatter, a ranking of categories calls for horizontal bars, and a trend over time calls for lines or day bars. A pie can work for parts of a whole, on the condition that the slices are few. Beyond these, Claude remains free to code stacked areas, dual axes, small multiples or annotated thresholds, since the deciding factors are the data's shape, count and meaning. This guidance on chart choice is the first step of the graphing skill in the claude-tag-data-viz plugin, published in anthropics/claude-tag-plugins.